To keep overnight tuning of a ski-resort FAQ bot from ever pausing, an engineer plans to add an approval flag permanently to the eval command. The flag is `--approve-harness`, and the loop is `/claude-api hillclimb`, which improves a Claude-powered app against a fixed eval.

That plan breaks a firm rule: `--approve-harness` must never be passed from an unattended round. The flag records the harness hash, computed over the runner, any lockfile beside it or in the run directory, and the files in `_state.json.harness_paths`. Later runs are compared against that recorded hash and exit 2 on a mismatch, which holds the loop until the user has seen the diff and accepted it.

The flag is the user's to run. When a round halts with exit code 2, the engineer reviews the diff, and if the change is acceptable, runs `--approve-harness` himself.